**On-call questions and answers: a manually provisioned MCP tunnel**

These answers concern MCP tunnels on Claude Platform (research preview; access by request) installed with the Anthropic Helm chart *without* programmatic access, meaning that the team supplies the tunnel token and certificates to Kubernetes as Secrets itself.

**Something is broken. Which Anthropic guide covers diagnosis?**
The MCP tunnels troubleshooting guide. It deals with three kinds of fault: connectivity, TLS, and routing. Collect logs from both containers in the pod first:

```bash
kubectl -n mcp-tunnel logs deploy/mcp-tunnel -c mcp-proxy
kubectl -n mcp-tunnel logs deploy/mcp-tunnel -c cloudflared
```

**Nothing is broken, but we want to tighten the deployment, replace credentials, or react to a breach. Same guide?**
No. Hardening advice, credential rotation, and breach response belong to the MCP tunnels security guide.

**Can a rotation cause a connectivity failure?**
Yes. Clicking **Rotate token** on the tunnel detail page in the Claude Console invalidates the current token immediately. A pod that restarts with the old token, whether through eviction, node drain, or OOM, cannot reconnect until the Secret is updated and the rollout completes. Apply the new token promptly:

```bash
kubectl -n mcp-tunnel create secret generic mcp-tunnel-token \
  --from-literal=tunnel-token='eyJ...' --dry-run=client -o yaml | kubectl apply -f -
kubectl -n mcp-tunnel rollout restart deploy/mcp-tunnel
```

For stricter availability requirements, programmatic access lets the chart rotate the token atomically.

**Who renews the server certificate?**
We do. Without programmatic access the chart deploys no renewal CronJob. Sign a fresh server certificate with the existing CA, do not regenerate that CA, and update the `mcp-tunnel-cert` Secret. The proxy hot-reloads the certificate from the Secret mount.